An IP paralegal has three license requests waiting: one engineer sent a Python requirements file, another named a single package, and a third pointed to a whole project folder. He wants to know how to hand each one to Claude.

The `oss-review` skill in the `ip-legal` plugin of Anthropic's claude-for-legal repository is invoked as `/ip-legal:oss-review`. Its argument can be a file path to a manifest or SBOM (software bill of materials), a package name, a repo path, or pasted text. The skill's own examples are:

```
/ip-legal:oss-review ~/code/my-project/package.json
/ip-legal:oss-review ~/code/my-project/requirements.txt
/ip-legal:oss-review redis
/ip-legal:oss-review ~/code/my-project  # repo root — scan all manifests
```

The second line matches the requirements file and the third matches the single package. For the project folder he passes the repo root, which scans all the manifests in it.